The entry titled Wrong domain or ID addresses a single problem with MCP tunnels in Claude Enterprise: setup has stored an incorrect value. That value is either a domain or an ID, and the remedy is to correct what setup stored. It is a separate reference topic from Setup repairs, which handles running setup again and revoking an unused certificate authority (CA), the credential that signs the tunnel's server certificate.